A test engineer wants her coding assistant to find the cause of a failing build before it tries any patch. Brendan MacLean, who uses Claude Code on the Skyline protein analysis software, wrote a debugging skill for that purpose. Skills are an open format for giving agents capabilities and expertise. His is designed to pull Claude out of what he calls "guess and test" mode and push it toward root cause analysis before attempting any fix. Skills can be triggered manually or automatically, and MacLean tunes his most critical ones with explicit conditions. The description of his debugging skill reads:

```
ALWAYS load when investigating bugs, failures, or unexpected behavior.
```

That line spells out when the skill should load.